**In-app Google sign-in (Claude Desktop on 3P)**

In-app Google sign-in lets users of Claude Desktop on 3P authenticate to Google Cloud's Agent Platform (formerly Vertex AI) with their Google account from inside the app. Devices need no preparation for it. The flow runs on a Google OAuth client that the administrator creates in the organization's own Google Cloud project, since Anthropic neither provides nor operates an OAuth client for this sign-in. The administrator then distributes that client's ID and secret to devices in the managed configuration.